Omar's agent drafts event websites on a model newer than Claude Opus 4.7, and his client wants a live checklist of the steps. He has been asking for numbered updates in the prompt and parsing them by hand.

The Claude Agent SDK's task-tracking tools, such as `TaskCreate` and `TaskUpdate`, report those steps as tool calls. From Claude Code v2.1.268, only Claude Opus 4.7, Claude Sonnet 4.6, Claude Haiku 4.5 and earlier models have them by default, so Omar has three ways to opt in:

1. Name one of the tools in `allowedTools` (TypeScript) or `allowed_tools` (Python).
2. List them in the `tools` option. It restricts the session's built-in tools to the ones it names, so every other built-in tool he uses must be listed there too.
3. Set `CLAUDE_CODE_ENABLE_TODO_TOOLS=1` in the `env` option.

In Python, the third way looks like this:

```python
options=ClaudeAgentOptions(env={"CLAUDE_CODE_ENABLE_TODO_TOOLS": "1"})
```